**How exactly is the message built that lets a second model pick up where a refused Claude response stopped? Python, please.**

The partial response becomes a final assistant message after your original messages. This is the first retry in fallback credit recovery (beta, header `fallback-credit-2026-07-01`), sent with the refusal's `fallback_credit_token` unless `fallback_has_prefill_claim` is `false`. Two edits happen first: `tool_use` blocks are filtered out, and if the last remaining block is text, its trailing whitespace is trimmed.

```python
def continuation(content: list[BetaContentBlock]) -> BetaMessageParam:
    blocks = [block for block in content if block.type != "tool_use"]
    if blocks and blocks[-1].type == "text":
        blocks[-1] = blocks[-1].model_copy(update={"text": blocks[-1].text.rstrip()})
    return {"role": "assistant", "content": blocks}
```

The retry's messages are then `[*messages, continuation(response.content)]`. Should the API reject them with a 400 error, resend the original messages with the token.